A support analyst tags @Claude in her team's Slack channel and notices that it has a tool her channel's administrator never set up. She asks where the tool came from.

It can come from a higher scope. @Claude gets such capabilities from identity profiles, which are named, reusable bundles of policy bound to scopes: the organization, a workspace agent scope, or a channel agent scope. Settings inherit from organization to workspace to channel. The `config-guide` skill of the claude-tag-troubleshoot plugin states that at session start, "every profile bound to any scope in the resolution chain is applied, additively." A session in her channel therefore receives more than the profiles bound to the channel agent scope. To trace the tool, she checks the profiles bound at every scope in the chain, including the workspace agent scope and the organization.